**Approval checklist before an EFS storage stack goes into your AWS account**

Use this list when your cloud team signs off on the CloudFormation template for a customer-held Amazon S3 bucket with Enterprise Frontier Safeguards (EFS).

1. **Confirm where the file came from.** Search it for `o-xxxxxxxxxx`. A match means it is the reading copy from Anthropic's documentation, where that string replaces Anthropic's AWS organization ID in the trust policies. Review the role policies in that copy, and deploy only the file that the Claude Console gives.
2. **Check `UserProfileId`.** The ingest, read, maintenance, media-erasure and verify roles share one `sts:ExternalId`. With the parameter set, it is `anthropic-efs:<OrganizationId>:<UserProfileId>`. Left empty, it shrinks to `anthropic-efs:<OrganizationId>`, and the roles accept calls that Anthropic makes for the whole organization, possibly including that company's other customers. A bucket for one customer of a company that offers Claude must not be deployed without the value.
3. **Inspect the deploying role's name and path.** `OnlyThisStacksAnthropicRoles` denies `s3:*` to any `anthropic-efs-*` role that is not `anthropic-efs-${RoleDigest}-*` in the bucket's own account, and `NoAnthropicRoleUnderAPath` denies callers matching `role/*/anthropic-efs-*`. Keep `anthropic-efs-` out of both the name and the path of any role of yours that needs the bucket.
4. **Make sure your tools use TLS.** `RequireTls` denies `s3:*` on the bucket and its objects whenever `aws:SecureTransport` is `"false"`.
5. **Record the dormant grants.** Anthropic did not use some statements when the template was written, among them maintenance's `ListUnfinishedMultipartUploads` (`s3:ListBucketMultipartUploads` on the bucket) and verify's `ReadInventoryManifests` and `ListInventoryReports`. They exist so that a later use needs no stack update. Leave them in place, because the roles and their policies are not to be edited after deployment.